**Do I need a platform-by-model grid for agent support?**

*I like spreadsheets, and I was about to build one with platforms as columns and Claude models as rows to track where Managed Agents agent definitions work. Worth the effort?*

The columns would all look alike. For Claude Managed Agents agent configurations (reusable, versioned agent definitions), model support is given as "All models" on the Claude API, Amazon Bedrock, Claude Platform on AWS, and Claude Models on Google Cloud (Anthropic managed). The status matches across the four as well: Beta. A single row reading "Managed Agents API, Beta, All models" captures it. A footnote for Amazon Bedrock is still useful, because some aspects of defining an agent work differently on that platform.